**First boot of a Claude Code self-hosted runner VM**

First boot is when a Claude Code self-hosted runner VM, built from an image and run as a systemd unit, finishes its setup for the self-hosted Agent Proxy (public beta). It has three steps: add the hosts entry for the proxy, place the secret that the runner starts with, then start the unit. Two things must stay out of the VM image: the secret, and `/var/lib/claude-runner-started`, the directory that the example unit creates when it starts.